**"Bottom line" in the launch-review memo**

"Bottom line" is the first heading after the title block in the default memo template of the launch-review skill, from the product-legal plugin in Anthropic's claude-for-legal GitHub repository. It holds one paragraph that says whether the feature can ship and what has to happen first. A call follows, chosen from four options:

```markdown
## Bottom line

[One paragraph: can this ship? What has to happen first?]

**Call:** [Clear to ship | Ship with conditions | Blocked pending X | Needs escalation]
```